# Code review: a classifier request ported to Claude Haiku 5.5

The pull request moves a ticket classifier from Claude Haiku 4.5 to Claude Haiku 5.5 on the Claude API. The request still contains these settings:

```json
{
  "max_tokens": 20,
  "temperature": 0
}
```

The description adds that `messages` ends with a partly written assistant turn, and that the parser reads the first content block as the label.

**On `temperature`:** Please remove it. Sampling parameters can trigger an error on Claude Haiku 5.5, and the same applies to `top_p` and `top_k` if other call sites send them.

**On the closing assistant turn:** That technique is assistant message prefill, and Claude Haiku 5.5 returns an error for it. The last message has to come from the user.

**On `max_tokens`:** The value remains valid, but it is risky. Thinking tokens draw on the same limit, so 20 tokens could be spent on a `thinking` block before the label is written. Please reconsider the number.

**On the parser:** Position is no longer a safe guide. Adaptive thinking, in which the model chooses when and how much to think, is the default on Claude Haiku 5.5, so `thinking` blocks can come first even though this request never mentions thinking. Pick blocks by `type`.

**On latency:** If speed was the reason for the tight settings, adjust the optional `effort` parameter, which is the better way to balance quality against speed and cost. Sending `thinking: {"type": "disabled"}` also works, provided that effort is `high` or below.